**Seeing Anthropic's key usage in Cloud Logging**

A freshly configured Google Cloud project keeps no Cloud Logging record of Anthropic using a Google Cloud KMS key for Claude, because the logging that would capture this activity is disabled until someone enables it. An administrator preparing customer-managed encryption keys (CMEK) fixes that ahead of setup by switching on two log types, one for reads and one for writes. In Google Cloud these are the Data Read and Data Write types of the Cloud KMS Data Access audit logs.